A Zoom app running on a device with no browser, such as a Meeting SDK app, has its own authorization flow. Before using it, the developer enables "Use App on Device", located at Features > Embed > Enable Meeting SDK. The flow is called Device Authorization, or the Device Flow, in the zoom-oauth skill of the partner-built Zoom plugin, kept in the anthropics/knowledge-work-plugins repository.